Pensive's platform for AI teaching assistants includes AI policy settings that instructors control. "Instructors can require students to explain their thought process before getting hints," co-founder Yoonseok Yang explained. He described what happens with that setting enabled: "If students press the hint button repeatedly without explaining their approach, Claude insists they show their work first." Anthropic's case study, which names Claude 3.5 Sonnet and Claude 3.7 Sonnet among Pensive's models, says Claude enforces these policies reliably when they are enabled.